A market research firm has Claude summarize thousands of open-ended survey answers in bulk. The dashboard stores only the job's ID, and the developer intends to fetch the summaries from Anthropic again whenever an analyst opens the quarterly report, possibly two months later.

That plan outlasts the retention window. In the Claude Message Batches API, which processes groups of Messages API requests asynchronously, results are available for 29 days after the batch's creation. The clock starts when the batch is created, not when it finishes processing, so time spent processing comes out of those 29 days.

For a report read over a whole quarter, the firm should copy the summaries into its own database within that window. In the Anthropic Go SDK, the call `client.Messages.Batches.ResultsStreaming(ctx, batch.ID, anthropic.MessageBatchResultsParams{})` delivers the results for saving once the batch has ended.